**Surely every organization can promote and remove admins over the Admin API as long as the auth is correct?**

Not necessarily: some Claude Console organizations might not support managing admins through the API. The sign is a 400 with no value in `error.details.error_code` on a request about an admin.

Rule out the credential first. An `ant` CLI sign-in token works only if you're an admin, and only from a listed address when IP allowlisting is on. A federation rule token with `org:admin` can't manage admins. An API key needs the exception for API keys turned on, plus a linked admin account for a personal or service account key.

If your credential and sending address meet those conditions and the codeless 400 persists, try the change in the Claude Console instead.